**Q: A teammate's shell profile sets `MCP_SDK_GENERATION=v1` before launching Claude Code. What does that do, and is it safe to copy?**

On Claude Code v2.1.323 or later, every Model Context Protocol (MCP) server connects through the v2 client runtime. Starting with `MCP_SDK_GENERATION=v1` puts that v2 runtime into compatibility mode, where Claude Code uses the handshake from before protocol revision 2026-07-28 and applies weaker sign-in checks.

Don't copy it by default. While the variable is set, an OAuth sign-in can complete during an authorization server mix-up attack, and your credentials can travel over the network unencrypted. If your MCP servers work without it, leave it out, and if you already have it set, remove it as soon as your servers connect fine without it.